An office manager reviewing last quarter's expenses finds that a colleague's paid invoices for Claude Max show his personal name where finance expected the company's. She starts drafting a request asking Anthropic to send corrected copies.

That request can't be fulfilled. For Claude Pro, Max, and Ultra subscriptions purchased on the web, there is no way to edit the information on a finalized invoice once it has been paid. Anthropic's internal teams also cannot reissue paid invoices or modify information on previous invoices.

The colleague can still change what is on file. In Settings > Billing, he can click "Update" next to the payment method to enter new billing details, and he can check the "Use a different name on invoices" box to use a name other than the one tied to his card. The earlier invoices remain unchanged.